`platform_memory_store_created` and `platform_memory_store_updated` are two activity types that the Claude Compliance API returns from `GET /v1/compliance/activities`. The first, a `PlatformMemoryStoreCreated` object, records that an agent memory store was created. The second, a `PlatformMemoryStoreUpdated` object, records that an agent memory store's name, description, or metadata was updated. Both identify the store with the string field `memory_store_id`.